**Passing hostnames to a forward proxy from a Claude apps gateway**

Some Claude apps gateways can reach the outside only through a forward proxy. For that setup, the Claude Code 2.1.277 release of September 18, 2026 introduced an option that skips local name resolution and gives the proxy the hostname on each outbound request. Turning it on means setting one environment variable to `1`:

```bash
CLAUDE_GATEWAY_PROXY_IS_EGRESS_BOUNDARY=1
```